`state_changes` records what a browser call caused on the side. It sits next to `tabs` in the `browser_state` block that your application returns for the Claude API's browser use tool (`browser_toolset_20260801`). It holds download events and one `tab_opened` entry for each tab that the call opened and that is still open when the call completes. Every such `tab_id` must also be listed in `tabs`. With nothing to report, leave the field out, because an empty array is rejected.

```json
"state_changes": [{ "type": "tab_opened", "tab_id": "tab-3" }]
```